**Can I commit plugin option values to the repo's settings?**

*New to Claude Code plugins here. I put our `pluginConfigs` into the project's `.claude/settings.json` so teammates would get the same option values, but the plugin acts as if they're missing. What did I get wrong?*

The location is the problem. `pluginConfigs` holds plugin option values, and Claude Code 2.1.207, from July 11, 2026, stopped reading it out of the project-level `.claude/settings.json`. After that change only three sources were honored for those values: user settings, settings passed with `--settings`, and managed settings. So each teammate can add the values to their own user settings, you can supply them through `--settings`, or they can be delivered through managed settings.